**Q: We run a small shop on MRPeasy, and I'm curious what Claude could actually look at through the MRPeasy plugin. Is it just orders, or does it go further than that?**

It goes well beyond orders. The MRPeasy plugin in the Claude marketplace can read these areas of your MRPeasy manufacturing ERP account:

- customer orders
- inventory and low stock
- purchase orders
- manufacturing orders
- BOMs (bills of materials) and routings
- shipments
- invoices
- reports

All of it is read-only and comes through MRPeasy's MCP server. You also see only the data that your own MRPeasy user rights allow, which may be narrower than the full list.